**Code review: a fast mode request in the Python SDK**

A pull request adds fast mode, the premium-priced Claude Platform option for higher output tokens per second, to a service that calls the Messages API on the Claude API.

```python
client = anthropic.Anthropic()

response = client.messages.create(
    model="claude-opus-5-5",
    max_tokens=4096,
    speed="fast",
    messages=[
        {"role": "user", "content": "Refactor this module to use dependency injection"}
    ],
)
```

**Model choice: approved.** Claude Opus 5.5 has fast mode marked available for the Messages API on the Claude API, as do Claude Fable 5.2 and Claude Mythos 5.2.

**Opt-in: approved.** `speed="fast"` belongs on the request in the Messages API. If this logic later moves to Managed Agents, the setting moves to the agent's model object.

**Author's question: should the call send `fast-mode-2026-02-01`?** It isn't needed here. That beta header is required only for Messages API requests to Claude Opus 5.

**Author's question: can the model become `claude-opus-5`?** Changing the model string is not enough. Fast mode on Claude Opus 5 is in research preview, access goes through the account manager, and the request would then have to carry the beta header.

**Author's question: does faster inference change data handling?** Fast mode uses the same Messages API endpoint as standard speed. It is eligible for zero data retention (ZDR), with restrictions that apply to Covered Models, and ZDR applies whichever speed is set. Fast mode is also eligible for HIPAA readiness. The endpoint to which both statuses apply is `/v1/messages` with `speed: "fast"`.